Text pasted into a Claude Code prompt can appear collapsed as a `[Pasted text]` pill, which hides its words from view. Claude Code 2.1.314 (October 30, 2026) made those hidden words count when looking through past prompts, so a search term found only within the pill still produced a match. The prompt history shortcut that gained this reach is Ctrl+R.